An administrator can supply Claude Desktop with SSH connections that get their host from a command, and users keep their own connections alongside them. This works for users signed in with a Claude account, from v3.6556.0 on macOS or Linux and from v4.16336.0 on Windows, where the connection has to go through the OpenSSH client. Delivery through server-managed settings is ignored, so the computer's managed settings file or MDM policy must carry the key, `sshHostCommands`.